**`time_bucket_width` (Usage and Cost Analytics API)**

`time_bucket_width` splits results of the beta Usage and Cost Analytics API into time buckets. It replaces `bucket_width`, the parameter in the legacy Claude Enterprise usage and cost reports, and accepts the same values. On the legacy `usage_report` and `cost_report`, `bucket_width` defaults to `1d`. The new parameter is optional and has no default, so daily rows have to be requested explicitly.

```
bucket_width=1d          # legacy Claude Enterprise reports
time_bucket_width=1d     # Usage and Cost Analytics API
```